**Q: I avoid touching `/effort` in the middle of a Claude Code session because I was told it throws away the prompt cache. I'm on Claude Fable 5.1. Should I keep avoiding it?**

On Claude Fable 5.1 you don't need to, provided that you run Claude Code 2.1.260 or later. That release, dated September 3, 2026, improved `/effort` on Claude Fable 5.1 so that changing effort mid-session no longer invalidates the prompt cache. The advice you heard describes the behavior before that version.

The improvement was stated for Claude Fable 5.1 specifically, so don't assume from it that other models behave the same way. With Claude Fable 5.1 selected, you can raise or lower the level with `/effort` partway through the conversation without that change invalidating the cache.